# Bug Report: Blank Phase Labels and False Checkmarks in the PHP Status Page

**Component:** PHP client for Claude Managed Agents (beta). The page shows workflow runs, which execute agent-written programs, and their phases, the named stages of a run.

**Symptom 1: blank labels.** The page looked for a name on `workflow_run.phase_started`. Phase events have none. Names arrive once, in `workflow_run.created`:

```json
{
  "type": "workflow_run.created",
  "workflow_run_id": "wrun_01J8XkN5uT3vHpLqRfWdY2",
  "name": "Find change-of-control clauses",
  "description": "Reads each contract and lists those that have the clause.",
  "phases": [
    { "id": "wrph_01Kd3b7c9", "name": "Reconcile the findings", "description": null }
  ]
}
```

*Fix:* save `phases`, then match each phase event's `workflowRunPhaseID` (PHP's spelling of `workflow_run_phase_id`; Java uses `workflowRunPhaseId`, C# and Go `WorkflowRunPhaseID`) to an entry's `id`. Link an end to its start with `phaseStartedID` (`phase_started_id`), which holds the start event's `id`.

**Symptom 2: crash on sparse runs.** The template assumed at least one phase and a text description. `phases` is always present but can be empty, and a run's or phase's `description` is `null` when the workflow gives none.

*Note for the template's owner:* names and descriptions are written by the model and can echo the user's request. A run's `name` may instead be one that the server assigned.

**Symptom 3: a success checkmark on an unfinished phase.** The page treated `workflow_run.phase_ended` as success. That event says nothing about whether the phase's work completed. It's also sent when the run's end closes a phase that was still open, which is why every started phase ends before `workflow_run.status_ended`.

*Fix:* label the phase "ended" and drop the checkmark.